**Raising accuracy on a visual analysis request**

When Claude's answers about an image are not accurate enough, the prompt in the Claude API request is the place to work. Spelling out how the image should be analyzed, showing a solved example or several, and splitting a hard job into smaller pieces can each raise accuracy dramatically. These approaches are known as detailed guidelines and analysis steps, one-shot or multi-shot examples, and breaking down complex tasks.